Some limits end a Claude task no matter what the model is doing, and the model has no view of them. Others are shown to the model so that it can adjust its pace, and they carry no enforcement at all. A timeout in the application's code belongs to the first group, while elapsed time displayed to the model belongs to the second. The enforced, invisible kind, applied by the code or the Claude API, is a stop. The visible, unenforced kind is a signal.